**Q: I've spent hours on a complicated build in Claude Code and I suspect the session is too close to its own work. What subagent setups address that?**

Two patterns in Anthropic's April 7, 2026 Claude Code subagents guide apply. In "independent review," a subagent (a separate Claude instance that starts with a fresh context window) evaluates the code without knowing what tradeoffs were considered, what approaches were rejected, or what assumptions were made. That outside view surfaces issues the main conversation might miss. In a "pipeline workflow," subagents are chained with explicit handoffs between phases so each stage receives focused context. The design subagent isn't distracted by implementation concerns, the implementation subagent works from a clean spec, and the testing subagent evaluates the result independently.